A partner who needs to register a deal, or to see live data on pipeline, enablement, certifications or payouts, can do so using a plugin for Claude, according to that plugin's Claude marketplace entry. The four data areas are not presented as a complete set, since the entry says live data extends to more than these. The plugin in question is EULER, a partner program plugin.